Ingrid starts each NDA review by retyping the same ground rules for Claude: which side her company is on, which file counts, and a reminder about the schedules. Those rules belong in the instructions of a Claude project, which apply to every chat started there. A useful set reads:

```
We sign as the receiving party unless I say otherwise. Review only against the positions in nda-playbook-v3.docx, and read the whole agreement, schedules included, before you report anything.

If the agreement refers to a document you can't open, name it. Do not state a legal conclusion the playbook doesn't support.
```

The text fixes the signing role, confines the review to one playbook file, requires a complete read, surfaces unavailable documents, and bars unsupported conclusions. Ingrid changes details such as the file name to match her team.